GetSearchablePDF, the Claude marketplace connector that turns scanned PDFs into searchable PDFs within the chat, provides five tools. Its listing names them as `searchable_pdf_convert`, `searchable_pdf_pages_left`, `searchable_pdf_prepare_upload`, `searchable_pdf_redo_with_ocr` and `searchable_pdf_status`. Every one of the five tool names begins with the same prefix, `searchable_pdf_`.